Marcus manages a project to put calling and texting into a car dealership's customer system. His developers know the individual pieces, but he wants an ordered plan from first setup to ongoing upkeep so that he can set milestones.

The phone skill of the Zoom plugin for Claude, a partner-built plugin in Anthropic's knowledge-work-plugins repository, gives a seven-stage lifecycle for a Zoom Phone integration:

1. Provision
2. Authorize
3. Initialize UI
4. Engage
5. Persist
6. Post-call
7. Operate

The order runs from account setup and OAuth authorization, through loading the Smart Embed interface and starting calls or SMS, to saving records, storing post-call notes and tracking deprecations. Marcus can turn each stage into a milestone, with Provision first and Operate last.